Code that handles a failed approval of a spend limit increase request in the Claude API can check for the endpoint's own error code, `sandbox_egress_restricted` (HTTP 403), by reading the response body. For the beta Approve Spend Limit Increase Request endpoint, that string is found by going into the `error` object, then its `details`, then `error_code`. Written as one path, the field is `error.details.error_code`.